# Timeline: from "they said yes" to day 30

The onboarding reference of hiring-screener, a skill in Anthropic's Small Business plugin (GitHub repository anthropics/knowledge-work-plugins), runs from a candidate's acceptance through the first 30 days of work.

**When the owner picks someone.** Claude is told to generate the onboarding checklist. Every line gets an owner and a date, and the lines fall into six groups: paperwork, payroll and benefits, access and accounts, equipment, people and schedule, and learning.

**Before the offer letter goes out.** The letter sets out role, start date, pay, classification and reporting line, and it names any conditions, for example a probation period, a background check or license verification. The owner confirms its numbers first, since the letter is a commitment and a wrong rate in writing is hard to walk back. The owner also approves the exact document and the recipient. With DocuSign connected, the letter is then routed for signature; without it, Claude produces DOCX and PDF versions that the owner sends.

**Before day one.** Three checkpoints go on the calendar in advance: end of week 1, day 14 and day 30.

**The day before the start date.** Email, keys, alarm code and vehicle are confirmed to work. The reference says to do this the day before and not on the morning, and calls it "the single highest-value item on the checklist."

**End of week 1.** The questions are whether the hire has what they need and what is unclear. Problems are cheap to fix at this point.

**Day 14.** Both sides say how the work is going. This is the first real feedback, and it runs in both directions.

**Day 30.** The checkpoint is an honest read on fit.